**I copy the first line of each function's code comment into the tool description. Things like "Looks up an order." Is that enough for the Claude API?**

One short line leaves Claude with little to go on. A tool is a function that you define for Claude with a name, a description and a JSON Schema, and Claude relies heavily on the description to understand when the tool applies and how to use it. Write out both parts in detail, and describe each property too:

```json
{
  "name": "get_order_status",
  "description": "Look up the current status of one order. Call this when the user asks where an order is or whether it has shipped. Pass the order number the user gave.",
  "input_schema": {
    "type": "object",
    "properties": {
      "order_number": {
        "type": "string",
        "description": "The order number from the user's message"
      }
    },
    "required": ["order_number"]
  }
}
```